**Worked example: a two-statement batch in the Redshift Data API**

Suppose one statement creates a temp table and a second reads from it. `BatchExecuteStatement`, described in the redshift-api skill of Anthropic's claude-tag-plugins repository, runs up to 40 statements as a single transaction. It takes the usual connection fields plus a `Sqls` array.

```json
{
  "ClusterIdentifier": "my-cluster", "Database": "dev", "DbUser": "me",
  "Sqls": [
    "CREATE TEMP TABLE tmp AS SELECT * FROM t WHERE id = :id",
    "SELECT * FROM tmp"
  ],
  "Parameters": [{"name": "id", "value": "42"}],
  "StatementName": "batch"
}
```

The batch has a single `Parameters` array that all of its statements share. Here only the first statement references `:id`, which is permitted because each statement can use a subset. Adding a parameter that neither statement mentions would break the rule that every parameter must be referenced by at least one statement.

The response is `{"Id": "..."}`, and that value is the parent ID. Passing it to `DescribeStatement` returns a `SubStatements[]` array with one entry per statement. Sub-statement IDs are the parent ID followed by a suffix of `:1`, `:2` and so on.

`HasResultSet` shows which entries have rows. It is `false` for DDL/DML such as INSERT, UPDATE and CREATE, which leave nothing to fetch. The rows wanted in this example come from the `SELECT`, so `GetStatementResult` is given that sub-statement's `Id`, the one ending in `:2`, rather than the parent `Id`.